**Q: Got a 403 with `user_profile_not_billable` from the Claude API. Meaning? Any way to see the reason?**

It means that the request's user profile, the registration of the end customer the request is for, cannot be billed. The Claude API returns `user_profile_not_billable` with HTTP status 403, and the response gives no more specific error code and does not say what the reason is. Its `details` value, a `UserProfileNotBillableErrorDetails` object, holds `error_code: "user_profile_not_billable"`.

Another billing error, `user_profile_billing_not_authorized`, also uses status 403 and concerns the customer's authorization to be billed. Read the error code to tell the two apart, since the HTTP status is the same.